**I edited the settings file for SSO and tokens still don't work. Did I skip something?**

*Self-hosted Claude Managed Agents. The YAML looks right to me.*

Check whether you restarted. Single sign-on setup has three steps, and the settings edit is only the middle one:

1. In your identity provider, register the server as an API under an identifier such as `api://cma-server`, and have clients request tokens for it.
2. Add the provider as an entry under `auth.issuers` in the settings file.
3. Restart your servers.

To confirm that it works, call any route that accepts the server API key with this header:

```
Authorization: Bearer <token>
```

Each token-authenticated request leaves a log line with `auth=oidc`, the issuer's `name`, and the caller's subject as `sub=`.